**What does "adaptive thinking" mean for Claude Fable 5, and what happens if I never touch the effort setting?**

Adaptive thinking means the model decides for itself how much to think, steered by the effort parameter. On Claude Fable 5 it is always on. If you leave effort unset on the Claude API, Claude Fable 5 uses its default, `high`.

A similar term can cause confusion. Extended thinking is the manual mode on earlier Claude models, where the developer sets a thinking budget with `budget_tokens`. Claude Fable 5 uses adaptive thinking, so effort is the control for steering how much it thinks. Defaults vary across the lineup: Claude Fable 5.2 also defaults to `high`, while Claude Opus 5.6, Claude Sonnet 5.6 and Claude Haiku 5.5 default to `medium`.